**Comparing Zoom's official Team Chat chatbot repositories**

The Zoom plugin for Claude, a partner-built plugin in Anthropic's knowledge-work-plugins repository, lists twelve official Zoom repositories under the heading Team Chat & Chatbots. They can be sorted by purpose as follows.

| Purpose | Repository | What it is |
|---|---|---|
| Building a bot | `node.js-chatbot` | Node.js chatbot library |
| Building a bot | `node.js-chatbot-cli` | Chatbot CLI tool |
| Building a bot | `chatbot-nodejs-quickstart` | Node.js chatbot quickstart |
| Building a bot | `chatbot-python-sample` | Python chatbot with threading |
| Example | `unsplash-chatbot` | Sends Unsplash photos in Team Chat |
| Example | `vote-chatbot` | Voting bot |
| Example | `catbot` | Cat photo bot |
| Example | `zoom-team-chat-shortcut-sample` | Recording management shortcut |
| Outside service | `Zoom-Chat-Neural-Search-Assistant-Sample` | Cerebras and Exa search bot |
| Outside service | `zoom-teams-chat-snowflake-sample` | Snowflake and Cortex integration |
| Outside service | `zoom-erp-chatbot-sample` | Oracle ERP integration |
| Outside service | `zoom-chatbot-claude-sample` | Anthropic's Claude in Team Chat |

Node.js developers have a library and a quickstart described as Node.js projects, while Python is represented by one sample whose description mentions threading. Among the examples, two bots deal in photos and one runs votes. The shortcut sample differs from the rest, since it is described as a shortcut for managing recordings.

The Team Chat sample is one of two repositories in the plugin's list that use Claude. The other is `meetingbot-recall-sample`, a meeting bot that combines Recall.ai with Claude, and it appears under the Zoom Apps SDK heading.